**Threshold compaction vs on-demand compaction on Claude Platform: what's the real distinction?**

It comes down to who chooses the moment the summary is written. Both kinds are supported, and both replace older conversation context with a summary.

With threshold compaction, the API chooses. You set a token threshold on your ordinary Messages API requests through the beta `compact_20260112` edit (header `compact-2026-01-12`), and the summary is written automatically once input tokens reach it. The default threshold is 150,000 tokens.

With on-demand compaction, you choose. The developer decides when the summary gets written.

If conversation size should drive the timing, threshold compaction is the automatic option. If your application should control the timing itself, look at on-demand compaction.